**Nothing to send back for a denied custom tool call**

When a custom tool call in Claude Managed Agents (beta) is denied, the server supplies the answer, so your client neither runs the tool nor returns output. The other two paths do end in a `user.custom_tool_result`: calls permitted outright get it right away, and calls that need approval get it after you send an approving `user.tool_confirmation` and run the tool. To tell those two apart, read `evaluated_permission` on the `agent.custom_tool_use` event, where `allow` marks the first and `ask` marks the second. Java and PHP name the field `evaluatedPermission`; C# and Go name it `EvaluatedPermission`.